**Worked example: how Matillion tested an agentic data assistant**

Matillion's testing of Maia, its Claude-powered AI assistant for data pipelines, shows one way to measure an agent. The details come from Anthropic's case study of the company.

**The problem Maia targets.** Data engineering had become a bottleneck, with requests for dashboards or new data sources often waiting weeks or months. The case study said generative AI adoption was increasing the load, since data teams must build pipelines feeding AI processes while handling the data those systems produce.

**The system under test.** Over two years, Maia developed from simple auto-documentation to full agentic capabilities, with tool-call access to almost the complete functionality of the Data Productivity Cloud. Beyond building pipelines from natural language, Matillion uses Claude to migrate existing ETL processes from legacy codebases without manual recreation, to run autonomous data operations from sampling data to optimizing transformations, and to maintain and optimize existing pipelines as requirements change.

**The roles.** Matillion's framework used three LLMs in concert:

1. The first ran Maia.
2. The second played the role of tester.
3. The third acted as judge and verified the outcomes.

**The measurements.** Across scenario sets, the framework tracked three quantities:

- time taken
- tool selection accuracy
- token consumption

Tool selection accuracy bears directly on Maia's design, because tool calls are how Maia reaches the platform's functions.